A bug report lands on a personal-budgeting app: "Reasoning notes freeze, then appear all at once." The developer spends an afternoon hunting for buffering in his TypeScript server and finds none. The app streams from Claude Opus 5.6 with this setting:

```typescript
thinking: { type: "adaptive", display: "summarized" }
```

This is how the Claude API behaves on that model. A thinking block is the part of a response that holds the model's reasoning, and `display: "summarized"` requests a summary of it. On Claude Opus 5.6 and Claude Sonnet 5.6, that summary is delivered only when its thinking block finishes.

The interface can cover the pause with a placeholder. A `content_block_start` event whose `event.content_block.type` is `"thinking"` signals that the block has begun, so the app can show "Thinking..." there and swap in `event.delta.thinking` when `"thinking_delta"` deltas arrive.